`ip_not_in_allowed_range`, returned with status 403 by the IP allowlist endpoints of the Claude Admin API (beta), says that the organization's allowlist is on and the caller's address isn't on it. Send the request from an address that is listed. If you added the caller's range only moments ago, try again later. This code differs from 403 `sandbox_egress_restricted`, which means that the request came from a Claude sandbox with restricted network access and has to be sent from outside that sandbox.